**No subagent started after the user interrupted**

On Claude Code v2.1.304 or later, a mod that tries to launch a subagent after the user has stopped a turn, and before the user has sent new input, gets no subagent. The promise still resolves, so the mod has to inspect the result: it carries a `deny` field with the reason, which after an interruption reads `the session was stopped and nobody has sent input since`. Nothing repeats the attempt automatically, and the mod retries from a `turn.complete` hook. The mods API method that behaves this way is `$.agent.spawn`.